The QuickDesign skill tells Claude never to run `quickdesign spy add` silently and always to confirm with `AskUserQuestion` first. The command, which registers a brand in the Spy Brands competitor ad library, burns no user-visible credits. It does, however, hit Meta Ad Library and create a public database row that other users see in `spy brands` lists. Before running it, Claude is also to state the step, the 0-credit cost and the ~10s latency in the plan summary.